**Choosing how to customize Claude in the Agent SDK**

Three questions separate the ways to shape Claude's behavior in the Claude Agent SDK: where the instructions are kept, how they get shared, and how much of the `claude_code` preset (the Claude Code CLI's system prompt) survives. Per-project instructions on the filesystem point to CLAUDE.md. Files reusable across projects point to output styles. Session-only additions that keep the preset point to `systemPrompt` with `append`. Complete control, at the cost of the preset's tool guidance and built-in safety, points to a custom `systemPrompt`. Those four are the available methods.